Showroom visitors try out a smart-home assistant that can dim lights, lock doors and set thermostats through tools. For the demo kiosk, the developer wants Claude only to talk about what it could do. So far the safeguard is a line in the prompt, in capital letters, asking Claude not to touch anything.

The Messages API offers a parameter for this. On February 27, 2025, Anthropic added a `none` option to `tool_choice`, the Messages API parameter that governs tool calling. The `none` option prevented Claude from calling any tools. The kiosk build could set `tool_choice` to the `none` option on every request, while the build installed in real homes left it off and kept its device tools working. Because `none` applied to all tools, it suited the kiosk, where no device action was wanted at all.